An administrator who wants to look through audit history in HighQ from within Claude can do so across both sites and iSheets. The Claude marketplace listing names administrators specifically for this capability. It comes with the HighQ plugin, the read-only connection between Claude and a team's HighQ matters, whose audit tools are named `list_isheet_audit_events` and `list_system_audit_events`.